**`workspace_arn` holds a Bedrock project ARN**

`workspace_arn` is the body field that names the Amazon Bedrock project when a platform links it to an end customer's Enterprise Frontier Safeguards (EFS) user profile. Its value is the project's ARN exactly as AWS returned it:

```python
body = {
    "workspace_arn": "arn:aws:bedrock:us-east-1:123456789012:project/proj_abc123def456",
    "application_token": os.environ["APPLICATION_TOKEN"],
}
```

The profile's ID goes in the URL path of the beta endpoint, `/v1/user_profiles/{profile_id}/providers/aws/bedrock_workspaces`. The request is sent with a credential that belongs to an Organization Admin.